OffDeal, an AI-native investment bank, relied on a long-context model from another provider before it switched to Claude. The team packed the full context into every call, choosing this over RAG (retrieval-augmented generation, which fetches selected material for the model) in order to preserve accuracy. According to Anthropic's case study, the approach worked until the team reached the million-token limit. At that point, API calls simply failed.